**Fresh Managed Agents install on a GKE cluster that can't be upgraded yet**

Suppose a GKE cluster has to remain below 1.36.3-gke.1767000 for now, and a team wants the latest release of self-hosted Claude Managed Agents on it. Upgrading first is preferred, but the install can go ahead: hold automatic upgrades, install, then migrate the sandboxes while the hold is still in force. On either version, sandbox pods depend on the Agent Sandbox add-on. If someone enabled it earlier, find out whether a migration is needed, regardless of whether any sandboxes exist. Otherwise, switch it on with the `--enable-agent-sandbox` flag:

```bash
gcloud beta container clusters update <cluster> --enable-agent-sandbox
```